**Q: I was halfway through some git surgery when I ran `/ship` in Claude Code, and it answered "A merge, rebase or similar is unfinished here". Should I simply abort everything?**

Be careful with that, because aborting can discard work. The message asks you to either finish or abort the git operation that's in progress.

`/ship` needs a branch that it can commit to and push, and a few checkout states don't provide one. In the middle of a rebase, finish the rebase. In detached HEAD state, check out a branch. When the checkout is back on a branch with no operation pending, run `/ship` again with the same arguments.